Claude Opus 4.7 offers several effort levels in Claude Code: `low`, `medium`, `high`, `xhigh` and `max`. Anthropic recommends that people upgrading to this model experiment with effort rather than simply port over the setting they used before. Its article of April 16, 2026 adds that users can toggle between effort levels during the same task, which lets them manage token usage and reasoning more effectively.